**Session resume in the V2 session API (TypeScript Agent SDK)**

Session resume was a feature of the experimental V2 session API in the TypeScript Agent SDK. Given the session ID from a previous interaction, an application could pick that conversation up again at a later time. It suited long-running workflows and programs that had to persist conversations across application restarts. The V2 interface is available through Agent SDK 0.2.x and was removed in 0.3.142, so it is no longer supported. Code on newer versions continues a saved session through the `query()` API and its `options.resume` setting.